Can a PHP app that uses Claude Sonnet 5.6 send those requests through the Anthropic PHP SDK's Amazon Bedrock client? No, and the answer is the same for Claude Opus 5.6, Claude Fable 5.2 and Claude Mythos 5.2. All four are absent from that client, which is the class `MantleClient` in the `Anthropic\Bedrock` namespace and which connects to Bedrock's Messages-API endpoint.